**What a gateway does with the model name Claude Code sends**

Each request from Claude Code arrives carrying a name like `claude-sonnet-4-6`, and the gateway has to decide which upstream model that name stands for. Administrators usually set this in a routing table or model list, which most gateway products keep in their own configuration. Every name that developers use needs a mapping. Among the requirements for an LLM gateway for Claude Code, this one is called routing Claude model names.